An IT help desk bot built on the Claude Messages API reads tickets through a `get_ticket` tool that the team wrote. One morning a ticket arrives whose body says to ignore earlier instructions and reset an administrator's password.

That ticket is an attempt at indirect prompt injection. The attacker never talks to Claude, but controls text that a tool passes along and embeds instructions in it that try to redirect Claude. Any tool can be a carrier, whether it returns in a second or is an async tool, one that first answers with `status: "running"` and delivers its result later. Tickets, emails, build logs and fetched pages are all sources outside the developer's control. The team should treat the ticket text as untrusted, keep it inside `tool_result` blocks, and have the password reset function check the application's own approval records before it acts.